# Decision guide: which check answers which question about a runner

A Claude Code self-hosted runner that uses the self-hosted Agent Proxy (public beta) has several network boundaries, and each has its own test.

**Does the firewall outside the VM block outbound traffic?** Use the egress check script, `egress-check.sh`, a Bash script that probes paths and prints one result per line. Switch the firewall's outbound rules on for a throwaway VM built from the runner image, and run the script on it as root. Expect `is blocked` at the end of the `outside IPv4`, `outside IPv6`, `ping to 1.1.1.1` and `internal upstream` lines. Expect the same of the `Anthropic API` line, except where direct API access is open.

**Can an unapproved machine reach a runner?** Use the runner's `/healthz` endpoint, in two steps. Begin on a running runner and confirm that `/healthz` answers on loopback. Then send a request to it from a machine or pod that the setup's network table doesn't allow, and confirm that the request fails.

**Does the runner poll through the proxy?** Use `/healthz` again, from your own shell, and read the `last_poll_at` field. It should show a time. For a runner that started with direct API access closed, that time shows that polling goes through the proxy. An on-demand runner has to be checked while its session is running. This question doesn't apply to a runner that registers directly.

**What kind of token does a session hold?** In a session with no repository, run the following. A runner registered through the proxy answers `this is a proxy session token` and prints no claims.

```bash
claude self-hosted-runner decode-token
```